**Recognizing the request Zoom sends at webhook setup**

To verify a webhook endpoint at the time it is configured, Zoom sends that endpoint a validation request. A handler can recognize it by reading the JSON body, whose `payload` object carries a `plainToken` string. The webhook verification reference in the partner-built Zoom plugin for Claude gives this example body:

```json
{
  "event": "endpoint.url_validation",
  "payload": {
    "plainToken": "random_token_string"
  }
}
```

This step is Zoom's URL validation, and the `event` value that identifies it is `endpoint.url_validation`.